# Troubleshooting: my Claude Agent SDK agent answers from a CSV instead of CLAUDE.md

**Symptom.** A Python agent built with the Claude Agent SDK on `claude-opus-5-5` reports detailed month-by-month numbers when you expected the simplified summary in `CLAUDE.md`. In the Claude Cookbook tutorial "The chief of staff agent" (September 12, 2025), `CLAUDE.md` gives $500K burn and 20 months of runway, while `financial_data/burn_rate.csv` gives $525K gross and $235K net burn.

**First, confirm the setup.** `CLAUDE.md` is the agent's persistent memory and instruction file, and Claude Code reads it automatically at initialization when it sits in the project directory. Check that the file is in the working directory (`chief_of_staff_agent/CLAUDE.md` in the tutorial), that `cwd` names that directory, and that `setting_sources=["project"]` is passed:

```python
from claude_agent_sdk import ClaudeAgentOptions

options = ClaudeAgentOptions(
    model="claude-opus-5-5",
    cwd="chief_of_staff_agent",
    setting_sources=["project"],
)
```

**Likely cause if the setup is correct.** Nothing is broken. `CLAUDE.md` provides context and guidance, and it places no hard constraint on which data sources the agent consults. With both the summary and granular files such as CSVs available, the agent may read the granular ones to give a precise answer. The tutorial describes this as expected, and as desirable in production systems, where agents should find the best data source.

**Fix.** State the level of detail in the prompt. The tutorial's recommended remedy is an explicit instruction, and its sample wording is "high-level financial numbers from context". That phrase signals that the executive summary is wanted rather than the precise monthly data:

```python
await agent.query(
    "What's our current runway? Use high-level financial numbers from context."
)
```

Here `agent` is an open `ClaudeSDKClient` created with the options above.